A game studio wants Claude Sonnet 4.6 to write the entire branching dialogue file for a town of characters in one pass. Today the pipeline asks for it in pieces and glues them together, and character names drift between the pieces. Nobody needs the result in real time.

A higher output cap fits this job. On March 30, 2026, Anthropic raised the `max_tokens` cap to 300k on the Message Batches API for Claude Opus 4.6 and Claude Sonnet 4.6. It was meant for longer single-turn outputs: long-form content, structured data and large code generation tasks.

The studio submits the job through the Message Batches API, includes the `output-300k-2026-03-24` beta header and sets `max_tokens` as high as 300k. The raise was announced for that API and those two models, so the request has to meet all of these conditions.